Owen, a junior engineer at a bakery chain, is going through the Terraform reference for Claude Tag in Slack. Two headings under the instructions and model entries have nothing listed beneath them, while their neighbors list ID fields. He asks his mentor which field he should be reading there.

None is documented. For the `anthropic_beta_claude_tag_slack_channel` resource in the Anthropic Terraform provider, which is beta pre-release software, `sources.instructions` and `sources.model` each include read-only `default` and `slack_default` blocks. The nested schemas for `sources.instructions.default`, `sources.instructions.slack_default`, `sources.model.default` and `sources.model.slack_default` list no attributes.

The other four blocks do list contents. `slack_channel` and `slack_parent_channel` contain `slack_channel_id`, `slack_workspace` contains `slack_workspace_id`, and `slack_grid_channel` contains `slack`. Owen's code has no documented identifier to read from `default` or `slack_default`.